**The reference model that DestVI needs**

Before DestVI can deconvolve spatial spots into cell type proportions, a separate model has to be trained on the single-cell reference. Training on the spatial data comes only after this step, because DestVI is built from the finished reference model. According to the scvi-tools skill in Anthropic's bio-research plugin, the DestVI workflow cannot skip this model. It is a conditional scVI, available in scvi-tools as `scvi.model.CondSCVI`.